**Q: We send documents to investors by link all the time. Am I right that the Papermark plugin can delete a link from Claude as well as make one?**

Yes. The Papermark plugin, which connects Claude to Papermark data rooms and tracked documents, manages share links with three tools: `create_link`, `get_link` and `delete_link`. As the names indicate, they create, retrieve and delete a link. Papermark's Claude marketplace listing says the secure share links you generate can come with expiration dates, NDAs and dynamic watermarks, and that you request them in natural language.